# Scenario: a day of Rust work with Claude Code 2.1.352

A developer is building a Rust service that calls the Claude API. She works in the terminal, and her team uses Claude Models on Google Cloud (Anthropic managed).

In the morning she invokes the `/claude-api` skill. Release 2.1.352 added Rust to that skill, so in a Rust project Claude uses the Anthropic SDK for Rust instead of suggesting cURL.

Her session runs on Opus 5.5, and she types `/fast`. Fast mode came to Claude Models on Google Cloud (Anthropic managed) in 2.1.352, for Opus 5.5 and the newest Fable. If it is refused, it falls back to standard speed. A colleague in Claude Desktop doesn't get the option, because that app is excluded.

By the afternoon her work sits on a branch that is stacked on two others, meaning that it builds on them. She runs:

```
/code-review --stack --comment
```

The `--stack` flag, new in 2.1.352, reviews her branch and the two it is stacked on in a single run and groups the findings by branch. Because of `--comment`, each finding is posted to its own branch's pull request.

Elsewhere in 2.1.352, a size limit went up. The Artifact tool now publishes pages and files of up to 32 MiB, where the earlier limit was 23 MiB, so a 30 MiB file that was too large before now fits.